An operations administrator asks Claude to drop the quote request into a text file and skip the long reply. The supplier-quote-request skill in Claude for Manufacturing prints its documents in the reply, in full, apart from the bid comparison, which it saves as a page. A file instead of the reply is not accepted, because the person reads the reply, every delimited block and outbound check lives there, and a document only on disk has been neither seen nor checked. An additional saved copy is fine as Word or Excel, never `.txt`.

Further rules from `shared/replies.md` apply. A record handed to another skill is saved and summarised, never pasted as raw YAML. The name on an approval is asked for, never taken from the account, so the administrator is asked who is approving.